**Where do the verdict and token counts for a Managed Agents grading round show up?**

I'm building logging for rubric-graded sessions and want one record per round.

**Answer:** Log `span.outcome_evaluation_end`. Claude Managed Agents (beta) emits it once the grader has finished evaluating one iteration of an outcome (the target result you defined), and also when the session is interrupted with an outcome active. It contains `outcome_evaluation_start_id`, `outcome_id`, `result`, `explanation`, `iteration`, `usage` and `processed_at`:

```json
{
  "type": "span.outcome_evaluation_end",
  "id": "sevt_01jkl...",
  "outcome_evaluation_start_id": "sevt_01def...",
  "outcome_id": "outc_01a...",
  "result": "satisfied",
  "explanation": "All 12 criteria met: revenue projections use 5 years of historical data, WACC assumptions are stated, sensitivity table is included...",
  "iteration": 0,
  "usage": {
    "input_tokens": 2400,
    "output_tokens": 350,
    "cache_creation_input_tokens": 0,
    "cache_read_input_tokens": 1800
  },
  "processed_at": "2026-03-25T14:03:00Z"
}
```

The four `usage` fields give input, output, cache-creation and cache-read token counts.